A discount period is not a baseline, an unusually large single order skews the window it lands in, and returns have to be assigned to some period. For discounts, Claude is told to mark the promotional periods if the data exists, and to ask the owner if it does not and a sale has been mentioned. For a bulk or wholesale order, it is to flag the order and present the figures both including and excluding it. Returns come out of the period of the original sale, not the period of the return. These instructions are in the inventory-planner skill of Anthropic's small-business plugin.